`BetaRefusalFallbackHandler`, the beta handler in the Anthropic C# SDK that supplies refusal fallback from a client's `Handlers`, has an exception for one model. A request to `claude-sonnet-5-5` that sends `between_tools` can't use it. The restriction is defined by that combination of model and request content, so C# code for `claude-sonnet-5-5` should be checked for `between_tools` before it relies on the handler.